About 30 minutes now covers a setup that once demanded months of engineering work, Anthropic's case study on Zendesk reports. In that time a customer describes what it wants in plain-English instructions and, with a few clicks, links the agent to Zendesk actions and external tools such as Google Drive and Jira. The result is a Zendesk custom agent powered by Claude.